**Why a new MCP Inspector catalog may be empty**

A freshly created catalog containing only `{ "mcpServers": {} }` is the expected result when the MCP (Model Context Protocol) Inspector's CLI or TUI client creates the file; sample servers are added only when the web backend does the seeding. Once the file exists, no client seeds it again, since seeding is limited to a catalog that is not yet there. A file opened read-only through `--config` receives no seeding under any client.